**Are dreams covered by ZDR, and do the transcripts go away afterward?**

*I had the impression that session transcripts disappear by themselves once a session is over.*

On the first point, dreams in Claude Managed Agents (the research-preview jobs that reorganize a memory store using past sessions) are not eligible for zero data retention, or ZDR. One exception exists: self-hosted Managed Agents under Legacy ZDR.

On the second, transcripts don't vanish when the work ends. Sessions are stateful resources, and a session's transcript persists until you delete it. If you want a transcript gone, deleting it is a step you take yourself.